A Rust service that calls Claude Opus 4.6 on Amazon Bedrock's `bedrock-runtime` endpoint needs AWS credentials, a region and the right version header. Credentials come from the default AWS providers (`~/.aws/credentials`, or `AWS_ACCESS_KEY_ID` with `AWS_SECRET_ACCESS_KEY`). Models numbered 4.6 or lower require `anthropic-version` set to `bedrock-2023-05-31`. The Anthropic Rust SDK covers all three in a chain that starts with `bedrock::ClientBuilder::from_env()`.

```rust
use anthropic::{
    platforms::bedrock,
    types::messages::{MessageCreateParams, MessageParam},
};

#[tokio::main]
async fn main() -> anthropic::Result<()> {
    let client = bedrock::ClientBuilder::from_env()
        .region("us-west-2")
        .default_header("anthropic-version", "bedrock-2023-05-31")
        .build()?;

    let params = MessageCreateParams::builder()
        .model("global.anthropic.claude-opus-4-6-v1")
        .max_tokens(256)
        .messages([MessageParam::user("Hello, world")])
        .build();
    let message = client.messages().create(params).await?;
    println!("{}", message.text());
    Ok(())
}
```